**Q: Can I get Promptfoo to send more requests at once when I run the claude-cookbooks classification eval? How many does it do by default?**

The default concurrency, meaning the number of requests handled at the same time, is 4. You can increase it by adding the `-j` flag followed by a number. The classification evaluation README in Anthropic's claude-cookbooks repository gives an example that sets it to 25:

```
npx promptfoo@latest eval -j 25
```

This is the ordinary evaluation command, `npx promptfoo@latest eval`, with the flag appended. As with the plain command, run it from the `evaluation` directory after defining the `ANTHROPIC_API_KEY` and `VOYAGE_API_KEY` environment variables.